A bearer token for Claude in Amazon Bedrock draws its permissions from an IAM identity: the identity that generated it for a short-term token, or the IAM user it belongs to for a long-term token. When checking whether such a token can call the `bedrock-mantle` endpoint, inspect that identity. It needs a pair of permissions, namely `bedrock-mantle:CreateInference` together with `bedrock-mantle:CallWithBearerToken`.